**Reference Briefing: Filters, Details and Tools in Fever Event Discovery**

*What it is.* Fever Event Discovery appears in the Claude marketplace and can be added to Claude. It gives access, through Fever, to live entertainment experiences around the world.

*Tools provided.* The listing names two tools, `search_cities` and `search_events`.

*Filters and details compared.* The listing describes two separate sets of attributes. Filters are the criteria used to narrow a set of events, and details are the information returned about a given event. The table sets them side by side as the listing states them.

| Filters (narrow the results) | Event details (describe an event) |
|---|---|
| Popularity | Schedules |
| Price | Venues |
| Rating | Ratings |
| Proximity | Pricing |

Two attributes show up in both columns. Price can be used as a filter, and pricing is also among the details returned. Rating likewise serves as a filter and appears again as ratings in an event's details. Popularity and proximity are named only as filters, while schedules and venues are named only as details. The listing introduces the details with the word "including," so the four named items need not be the complete set.

*Whose claims these are.* The filters, the event details and the two tool names all come from Fever Event Discovery's own listing in the Claude marketplace.